A platform engineer at a logistics company scripts the company's cloud setup. She has applied the Terraform file for a Google Cloud Storage bucket and wants her script to confirm that Anthropic accepts the result.

The bucket is for customer-owned storage, the part of Enterprise Frontier Safeguards (EFS, in beta) that keeps a workspace's Sealed Safety Data in your own cloud account. Anthropic's record of the bucket is called an External Storage, and the Admin API's activate request asks Anthropic to check the setup behind it. Wait 10 minutes after the apply so the grants take effect, then send the request. It has no body. In the Python SDK, pass only the record's ID:

```python
client = anthropic.Anthropic()

storage = client.beta.organization.external_storage.activate(
    "estrg_01SDCCSbTxrXDpWc1phhtcfK"
)

print(f"status: {storage.status.type}")
```

When every check passes, the printed status is `available`.